**Q: What does the morning-plant-pulse skill in Claude for Manufacturing actually do?**

Morning-plant-pulse, part of the Claude for Manufacturing plugin in the anthropics/claude-plugins-official GitHub repository, runs an overnight chain that the skill calls Chain 3: `data-consolidate` → `daily-production-report` → publish. The first skill joins the plant's exports, the second computes the report, and the last step publishes a dashboard. The page is rebuilt overnight so that the morning production report exists before the morning meeting begins. According to the skill, a supervisor otherwise spends sixty to ninety minutes assembling that report by hand from the same four or five exports. The plugin is a reference implementation that is not actively maintained and is provided as is, without warranty.